The aia-generation skill, part of the ai-governance-legal plugin in Anthropic's claude-for-legal repository, contains a rule called "No silent supplement." It applies when Claude queries the configured legal research tool (Westlaw, EUR-Lex, regulator sites or a firm platform) about a regulatory regime's risk tiers or triggers and gets few or no results. The skill instructs Claude to report what the search found and stop there. Claude is told not to fill the gap from web search or from its own model knowledge unless it asks first.